Staff at a regional newspaper mention that signing in looked different on Monday. Tomás, the administrator, wants to check whether someone changed the rule that forces everybody through the company login.

He can look this up in the Compliance API activity feed. The activity type `org_sso_toggled` records that an organization's single sign-on (SSO) was toggled on or off, and filtering `GET /v1/compliance/activities` by that type lists those switches:

```
GET /v1/compliance/activities?activity_types[]=org_sso_toggled
```

Each result has a boolean `enabled` field, which tells him whether SSO login is enforced after the change. A value of `true` means SSO login is enforced from that point, and `false` means it is not. The `actor` and `created_at` fields on the same activity help him tie the switch to Monday's reports.